**High API failure rates on Zoom**

A high API failure rate, meaning a consistently high ratio of errors to requests, puts a Zoom app at risk. The API Architecture guide in the partner-built Zoom plugin's rest-api skill warns that Zoom may disable an app whose error-to-request ratio stays high. Its advice to developers of Zoom API integrations is to build robust error handling and graceful retry logic.